A logistics startup summarizes shipping delays with Claude, using a key and storage bucket that it holds. A large carrier now proposes supplying a different key and bucket for its own traffic, and a developer wonders whether he can reuse the profile ID already in the config file.

He can't. The ID belongs to a whole-application user profile for Enterprise Frontier Safeguards (EFS) on Claude Platform. One such profile covers an entire application when the builder answers No to the question about end users and holds the key and bucket. Holding them is part of what qualifies the startup for this path, and the profile is to be used only with that key and bucket. The developer keeps the existing profile on traffic tied to the startup's own key and bucket and leaves it off the carrier's proposed arrangement.